A general counsel has ten minutes before a meeting and three invention write-ups to act on. For each, she needs to know the next step.

Anthropic's ip-legal plugin, in the anthropics/claude-for-legal repository, has a skill called `invention-intake` that gives every screened disclosure one of three bottom-line verdicts. PURSUE means scheduling a prior-art search and attorney review. INVESTIGATE means that more information is needed on a specific open item. DECLINE must come with the concrete reason stated.

Each verdict is tied to something definite: a step to schedule, an item to resolve, or a reason to give. None of them says that the invention is "patentable," a word the skill tells Claude never to use as a conclusion. Even a PURSUE tells the general counsel only that the invention passed a first-pass screen and should go on to a search and an attorney.